**Myths and facts about the Connectors section of a Claude OAuth app**

The **Connectors** section on an OAuth app's **Settings** tab in the Claude Console is where a developer tests and submits sign-up from your connector. That feature, part of the Signing in with Claude beta, shows a **Continue with Claude** dialog box to people who add the connector.

**Myth: Only the Console account can open the test page.**
Fact: **Test sign-in** on the connector's row opens it as the Console account. For any other account, select **Copy test link** from the row's menu and open the link as that account.

**Myth: Each connector needs its own review request.**
Fact: **Submit for review** opens the **Submit connectors for review** dialog box, where you can pick as many as 10 connectors, provided their servers use this app's client ID. The Console might also let you include connectors in the app's own review.

**Myth: The workspace doesn't matter.**
Fact: A request made outside the organization's default workspace fails. Separately, some changes and data settings block or cancel a request.

**Myth: Anthropic will email the verdict.**
Fact: No email is sent. Watch the **Sign-up with Claude** column in the connector's row, whose four values are **Test link only**, **In review**, **Live** and **Not approved**.

**Myth: Test link only means that the request was lost or rejected.**
Fact: The label says only that the dialog box appears on the test page and nowhere else. An approved connector carries it until Anthropic turns the dialog box on, so submitting again is the wrong move. Anthropic support can tell you whether yours was approved.